While debugging a Terraform configuration that reads Claude's Slack access settings, a site reliability engineer named Hana asks whether she must switch on an experimental feature flag herself, and how she would send another one alongside it.

She does not need to add the first one. The `anthropic_beta_claude_tag_bundle` data source in the Anthropic Terraform provider reads a Bundle, a named set of access that Claude can use in a Slack channel or workspace, and it always sends `experimental-claude-tag-2026-10-21` in the `anthropic-beta` header.

For further values there is the optional `betas` argument, a List of String. Whatever Hana lists there goes into the `anthropic-beta` header in addition to two things: `experimental-claude-tag-2026-10-21` and the provider's own `betas`. The argument adds to those values and does not replace them. If she needs nothing extra, she leaves `betas` out and sets only the required `bundle_id`.